To cover all routes of a Claude Enterprise MCP tunnel with a single entry, use the wildcard `*.<your-tunnel-domain>`, substituting your tunnel's domain. Without the wildcard, every route's hostname needs its own DNS name. Either choice goes in the Subject Alternative Name, and the rule holds when you issue the tunnel's server certificate yourself.